**I learned that slash commands and skills are two separate systems in Claude Code. A coworker says they're one thing now. Did my setup's behavior change?**

Your coworker is right about the merge, and the merge itself didn't alter behavior. Claude Code 2.1.3, released on January 9, 2026, merged slash commands and skills. The stated purpose was to simplify the mental model, and the release note said explicitly that there was no change in behavior. What you learned describes Claude Code before 2.1.3, when the two were still separate concepts. The update changed how to think about them, and it left the way they behave as it was.